**Q: If I give Claude a transaction hash plus a month, the TRES Finance ledger link will show that transaction only when it falls inside the month. Have I understood that properly?**

That isn't how it works. According to the tres-ledger-link skill in the TRES Finance plugin for Claude Code, the dashboard ignores any date filter once the `transactionHash` parameter is set in the ledger URL. Your month would therefore not narrow the view. The skill's validation checklist covers this case: when a request contains a date alongside a transaction hash, Claude is told to warn the user that the date will be ignored.